**Q: I think my Node MCP server is finished. I've set `bin` to the built file and added a shebang to the entry point. Am I right that I should also run it against a test client, on top of compiling it?**

You're right. In the quality checklist of the mcp-builder skill's Node/TypeScript SDK v2 guide (anthropics/skills), verification has two parts: `npm run build` completes without errors, and the self-check script passes against the built server. That script starts the built server, calls its tools as a client would, and exits non-zero on any failure. The guide's example runs with:

```bash
npm run build && npm run smoke
```

Confirm your packaging details too. `bin` should point at `dist/index.js`, and `src/index.ts` should start with this line:

```typescript
#!/usr/bin/env node
```